Surf AI is one of the security platforms integrated with the Claude Compliance API, which is available to Claude Enterprise plans and Claude Platform customers. It reads Claude usage from the API and does three things with it: it detects unsanctioned MCP connections, it ties each of those connections to an accountable owner, and it drives remediation. In a Claude Enterprise organization, enabling the Compliance API is something only the Primary Owner can do.